# Turning on fast mode for Claude Fable 5.2, platform by platform

Fast mode is normally requested with `speed: "fast"`. On Claude Opus 5 it is a research preview that needs the `fast-mode-2026-02-01` beta header. These steps carry the setting over to Claude Fable 5.2.

**1. Change the model name.**

```python
model = "claude-opus-5"  # Before
model = "claude-fable-5-2"  # After
```

**2. Apply the rule for your platform.**

| Where the request goes | What to send for Claude Fable 5.2 |
|---|---|
| Messages API on the Claude API | `speed: "fast"`, with no header required. Requests that still send the header keep working. |
| Claude Models on Google Cloud (Anthropic managed) | `speed: "fast"` |
| Claude Models on Google Cloud (Google managed) | `speed: "fast"`, at prices that Google Cloud sets |
| Claude in Microsoft Foundry, deployments hosted on Anthropic | Call a `claude-fable-5-2-fast` deployment and omit `speed` |
| Claude Managed Agents | Remove `speed: "fast"` |

Foundry differs from the others because fast mode has a model ID of its own there.

**3. Update your cost figures.** Fast mode on Claude Fable 5.2 is $16 USD per million input tokens and $80 USD per million output tokens. The Claude Opus 5 fast mode rates are $10 USD and $50 USD.

**4. Check any other target model.** Claude Mythos 5.2 (`claude-mythos-5-2`, the replacement ID for `claude-mythos-5`) also supports fast mode in Messages API requests without the header, and on the Claude API its fast mode price equals that of Claude Fable 5.2. For any model you move to, look at the fast mode availability list. If the model isn't on it, delete `speed: "fast"`.